The crm-autopilot skill in Anthropic's Small Business plugin presents each proposed field change in its cleanup example as current → proposed, names the HubSpot property involved, and points to the email or meeting behind the suggestion. Two lines from the fictional Acme review show the form:

`hs_next_step`: "send pricing" → "wait for legal review sign-off."

`closedate`: May 15 → June 15.

Here `hs_next_step` is the next-step property and `closedate` is the close date. Both proposals cite an Apr 18 email from the contact Sarah.